Technical teams looking to deepen their Claude Code deployments are the stated target audience of an on-demand webinar on claude.com, one billed as a hands-on session for financial services (FSI) engineering teams. That webinar carries the full title "Claude Code for Financial Services: Learn from Boris Cherny, Head of Claude Code."